# Troubleshooting the TypeScript Agent SDK: spares, timeouts and approvals

**A session started from a spare produced no work.** A spare is the waiting Claude Code process that `prewarm()` returns (alpha, TypeScript Agent SDK v0.3.282 or later), and `spare.claim()` binds it to a session. The claim can fail, and the `claimed` promise reports it:

```typescript
spare.claimed.catch((error: Error) => {
  console.error("Claim failed:", error.message);
});
```

Check the start of `error.message`. Except for messages beginning with "option_not_applied", the prompt was not run, so start the session through `query()` instead.

**The message loop throws right after printing an error result.** This is the expected sequence for a refused claim: the query from `spare.claim()` yields the error result and then throws. Put the `for await` loop over that query in a `try`/`catch` block.

**The `timeout` passed to `createSdkMcpServer()` has no effect.** This option of the in-process MCP server limits that server's tool calls and replaces `MCP_TOOL_TIMEOUT` for it. The unit is milliseconds, and Claude Code ignores anything other than a whole number of at least 1000. A value of `30`, meant as seconds, is therefore ignored, while `30000` works. Also confirm that the SDK is v0.3.248 or later.

**`canUseTool` is bypassed for a tool marked `always_ask`.** The auto mode classifier can approve such calls in place of your `canUseTool` callback when the tool lacks an explicit `destructiveHint: true` annotation, the hint that a tool may perform destructive updates. The MCP specification gives this field a default of `true`, but Claude Code reads an unset value as `false` when it handles `always_ask` calls. Pass `{ annotations: { destructiveHint: true } }` as the last argument to `tool()`.